Claude Duet suggests connecting Shop Pay, Shopify's wallet, when the user asks for something that needs a payment. The suggestion is an additional way to reach the setup, alongside selecting the avatar in Claude Duet and choosing the option to connect payments. Claude Duet is a research preview for Pro and Max plans in the US, and it is the only place where Shop Pay is available for now.